**A thinking block and a text block, by example**

A thinking block keeps Claude's working apart from its answer in a Messages API response. Take a question put to Claude Opus 5.6: a $120 jacket is 25% off, there is a $15 coupon, and sales tax is 8%, so which reduction should come first? In its thinking, Claude works out both orders, reaching $75.00 with the discount first and $78.75 with the coupon first. The separate text block holds the conclusion: apply the discount first and pay $81.00.